**Exactly what data does the transport provider get from an MCP tunnel? I need the list, not reassurance.**

For MCP tunnels on Claude Platform, the outbound transport provider is Cloudflare, which acts as a subprocessor for the research preview. It receives four kinds of connection metadata:

- connection timing and byte-volume
- the egress IP address of the host running cloudflared, Cloudflare's connector inside your network
- a cloudflared host fingerprint
- the `*.tunnel.anthropic.com` subdomain assigned to your tunnel

What Cloudflare cannot read is the content of MCP requests or responses, because inner TLS ends at your proxy with a certificate that only you hold. Anthropic's agreement with Cloudflare restricts how Cloudflare may use the telemetry listed above.